**A redirect, a bad body or a slow answer: how each fails in Inference hooks**

If an AI security server replies to a verdict request with a redirect, Claude Enterprise Inference hooks treat it as a failure and do not follow it, since verdicts have to arrive as HTTP 200. Any other status shows up in **Test connection** as "Non-200 status". A reply whose body isn't a valid allow or deny verdict is reported as "Unparseable response". When the server fails to produce a verdict before the timeout expires, the label is "Timeout".